**Smaller model at high effort, or larger model at low effort?**

Cost per task is the figure to compare when a smaller model pushed to a higher effort level seems like the economical choice. One alternative often lands in the same cost range as Claude Opus and Claude Sonnet models and scores higher, so it deserves a row in the test: Claude Fable 5.1 at `low`. The model's improvement over Claude Fable 5 appears across the effort range, although the higher settings show the biggest jump.